# Troubleshooting: the Claude Office add-in gets no response from an LLM gateway

**Symptom.** The gateway answers requests, yet the Claude for M365 add-in in Excel, PowerPoint, Word or Outlook never receives those answers.

**Background.** The add-in's taskpane loads from `https://pivot.claude.ai`, a different origin from your gateway. Every call is therefore cross-origin, and the browser silently discards any response that lacks CORS (cross-origin resource sharing) headers.

**Check 1: the origin header is on every response.** Sending it only on the `OPTIONS` preflight is not enough. GET, POST and OPTIONS responses and all error responses need it, with either this value or `*`:

```http
Access-Control-Allow-Origin: https://pivot.claude.ai
```

**Check 2: the preflight lists the request headers.** The preflight response must name the headers that the add-in sends, for example:

```http
Access-Control-Allow-Headers: x-api-key, authorization, content-type, anthropic-version
```

**Check 3: which header carries the token.** By default the add-in places the gateway token in `x-api-key`. A manifest containing `gateway_auth_header: authorization` makes it send `Authorization: Bearer` instead. Under the Fetch specification, a `*` wildcard in `Access-Control-Allow-Headers` does not cover `Authorization`, so a gateway that uses this setting must list `authorization` by name.

**Check 4: route restrictions still let the preflight through.** A gateway that is limited to the add-in's required endpoints should match each full path, including any part that comes from `gateway_url` (such as `/bedrock`), because a prefix rule for `/v1/messages` also forwards `/v1/messages/batches`. On each allowed path the gateway must keep answering `OPTIONS`. The browser sends that request without the token, so the gateway cannot demand one there.